Ralph Loop is a plugin listed in the Claude plugin marketplace. It implements the Ralph Wiggum technique, which means running Claude in a while-true loop, handing it the same prompt on every pass, until the task is complete. The plugin's listing describes the result as "continuous self-referential AI loops for interactive iterative development." The prompt stays fixed from one iteration to the next, and Claude works on that one task repeatedly.